**If I type "Show companies hiring AI engineers this month", how is Claude supposed to know whether I mean new companies or ones we already have in Common Room?**

The Common Room plugin's prospect skill tells Claude to ask. Two object types could answer that request: `ProspectorCompany`, for companies not yet in Common Room, and `Organization`, for companies already in the workspace. Claude must settle which one is in play before running a query, and when a request could mean either, the skill supplies this question:

> "Are you looking for net-new companies not yet in Common Room, or filtering accounts already in your workspace?"

The separation carries through to the results, where Claude is told never to mix `ProspectorCompany` and `Organization` fields in one list.